A backend developer at an online bookshop wants to move her Go recommendation service to newer Claude models. Her code also switches on the reason each response ended, and she wants that switch to cover every case.

She needs version 2.26.0 of the Anthropic Go SDK or later. Released on 2026-12-21, it added the models `claude-opus-5-6` and `claude-sonnet-5-6`, the `schema_enforcement_failed` stop reason, and thinking titles as a beta feature. Her switch on the stop reason should gain a case for `schema_enforcement_failed`.

If she also reads `stop_details` through the beta types, one more version matters. Version 2.27.0, released on 2026-12-22, added `schema_enforcement_failed` to the beta `stop_details` types. In that release the beta `stop_details` became a union, so her code checks its type before reading a refusal's fields.